**My company added me to its Claude Team plan using the email I already had for Claude Pro. Are these now one account?**

No, you have two accounts on one email address. Your personal account is the Claude account you signed up for yourself (Free, Pro, Max, or Ultra). Your organization account is the one you get through your organization's Team or Enterprise plan. Claude lets both be tied to the same address, and each keeps its own separate chats and projects. A conversation you had in the personal account is found in the personal account, and work done in the organization account is found there. To reach the other set, click your initials or name in the lower left corner and select the other account.